**Q: The dated tool names confuse me. Does the date in something like text_editor_20250429 tell me when the Go SDK got it?**

Not reliably, so go by the SDK version. The Anthropic Go SDK (anthropic-sdk-go) added these versioned tools as follows:

| Tool | Go SDK version | Release date |
|---|---|---|
| `text_editor_20250429` | 1.3.0 | 2025-06-03 |
| `text_editor_20250728` | 1.7.0 | 2025-08-05 |
| `code-execution-2025-08-26` | 1.10.0 | 2025-09-02 |
| `web_fetch_20250910` | 1.12.0 | 2025-09-10 |

Of the four, only `web_fetch_20250910` reached the Go SDK on the date in its name. The other three arrived later: `text_editor_20250429`, for example, was added on 2025-06-03. Version 1.12.0 is the earliest release that follows all four additions.